A small business owner may prefer to deal personally with a job candidate who already works there or who came by referral, so Claude should check with the owner first and draft no message until then. A repeat applicant is handled differently: the earlier application gets pointed out, since a second try signals real interest that the owner will want to hear about. These two instructions are given in the hiring-screener skill of Anthropic's Small Business plugin.